A nightly export job at a furniture retailer failed. Sam, a data engineer, pressed re-run, it passed, and he would like to close the ticket before lunch.

The checklist for the `incident-investigate` skill in Anthropic's claude-tag-oncall plugin argues against closing it. Its heading for the case is "A retry that worked is evidence, not a fix." When re-running the failed thing made it pass and nothing else changed, whatever caused the failure is still there and will be back. The checklist gives a race and a dependency blip as examples of such causes.

The prescribed handling has two parts: report the issue as unresolved, and note the retry in that report. The checklist adds that one should never close on it. For Sam, the ticket stays open with a line recording that the second run passed with no other change made.